**Staging uses a plain gateway key and production uses Entra ID. For self-hosted Claude Managed Agents, what kind of value goes in each credential field?**

Neither field holds a secret. For staging, `inference.credentials.env.var` (`CMA_INFERENCE__CREDENTIALS__ENV__VAR`) is the name of the environment variable where the long-lived key lives:

```yaml
inference:
  credentials:
    supplier: env
    env:
      var: STAGING_GATEWAY_KEY
```

For production, `inference.credentials.azure.scope` (`CMA_INFERENCE__CREDENTIALS__AZURE__SCOPE`) is the scope for which the server requests Microsoft Entra ID tokens. Take the application ID URI, or the application ID, of the gateway's app registration and add `/.default`:

```yaml
inference:
  credentials:
    supplier: azure
    azure:
      scope: "<application ID URI>/.default"
```

Each setting is required with its supplier, and both apply only under `inference.provider: gateway`.